**Do I have to finish talking before I see what Claude for M365 heard?**

*I pictured it like leaving a voicemail: record the whole thing, stop, then wait for a transcript. Is that how voice prompts work in Claude for Outlook?*

No, there's no wait until the end. With dictation in Claude for M365, the transcribed words show up in real time while you talk. They appear in the composer, the chat input where you would otherwise type, so you can watch your prompt take shape as you speak it. This applies to the desktop versions of Excel, PowerPoint, Word, and Outlook, for organizations using direct Claude authentication. Office on the web and third-party platform connections don't offer dictation.